Admin chores finished, a developer of a hiking-trail recommender wants to reuse the same terminal for normal Claude API work, and wonders whether his API key has vanished from his other windows too. To sign in as an admin with the `ant` CLI, he had run `unset ANTHROPIC_API_KEY` and exported an admin token to `ANTHROPIC_AUTH_TOKEN`.

Those two commands changed environment variables only in the shell where they ran. Closing that shell undoes them. To keep using it, he unsets the token and sets the key again, since he uses one:

```bash
unset ANTHROPIC_AUTH_TOKEN
export ANTHROPIC_API_KEY=sk-ant-api03-...
```

The active profile needs its own cleanup, because the admin sign-in changed it for his other shells as well. If `default` was active before, he runs `ant profile activate default`.